`output-300k-2026-03-24` is a beta header for the Message Batches API on Claude Platform that permits up to 300k output tokens. Nine models support it: Claude Opus 5.5, Claude Opus 5, Claude Sonnet 5.5, Claude Sonnet 5, Claude Haiku 5.5, Claude Opus 4.8, Claude Opus 4.7, Claude Opus 4.6, and Claude Sonnet 4.6. The higher limit is for batch requests rather than synchronous Messages API calls.